An invalid cancellation notification, in the Model Context Protocol (MCP) 2026-07-28 specification, is a `notifications/cancelled` message that names an unknown request ID, refers to a request that has already completed, or is malformed. The receiver SHOULD ignore it. Doing so preserves the "fire and forget" nature of notifications and leaves room for the race conditions that occur in asynchronous communication.